The head of a research desk has a daily meeting at dawn, a list of reasons for holding each stock that keeps going stale, and no clear view of which upcoming events might move prices. She also wants new names to investigate.

Five skills in the equity-research plugin of Anthropic's Claude for Financial Services map to this routine, each with a slash command:

- morning-note (`/morning-note`): morning meeting notes and trade ideas
- sector-overview (`/sector`): industry landscape and thematic reports
- thesis-tracker (`/thesis`): maintains and updates investment theses
- catalyst-calendar (`/catalysts`): tracks upcoming catalysts across coverage
- idea-generation (`/screen`): stock screening and idea sourcing

For the stale reasoning she types `/thesis`, for the events `/catalysts`, and for new names `/screen`. The repository states that nothing in it constitutes investment advice.